An ID and an expiry are two things a Java program can read right after adding a file to the Claude Files API. Both come from the returned `FileMetadata`, through `id()` and `expiresAt()`, the latter an `Optional` that is empty when no expiry exists. The call producing that object is `client.files().upload(...)`, whose argument is a `FileUploadParams`. Each class lives in `com.anthropic.models.files`, and Anthropic Java SDK 2.56.0 or later makes the call without a beta header.

```java
FileMetadata meta = client.files().upload(
    FileUploadParams.builder().file(Paths.get("/path/to/doc.pdf")).build());
System.out.println(meta.id() + " " + meta.expiresAt());
```